**Taking stock of the add-ons**

A new chief of staff at an architecture practice asks Bea, the office's IT generalist, a simple question: which extra abilities has the Slack assistant been given? Bea was about to message each team lead and piece together a list by hand.

The admin page for Claude Tag already keeps that list. Claude Tag is Claude working in a team's Slack channels, available on Team and Enterprise plans, and it is managed after launch at `claude.ai/admin-settings/claude-tag`.

Under **Claude's access**, Bea opens **Skills and plugins**, one of five tabs there. It holds the skills and plugins Claude uses anywhere in Slack, so she has one place to look. The services Claude connects to, along with their credentials, are listed separately on the **Claude's connectors** tab.